**Q: I changed `HOST` on the Managed Agents MCP server's HTTP entrypoint and now it refuses to start. What am I missing?**

Check whether `ALLOWED_HOSTS` is set. In the `managed-agents/mcp-server-typescript` quickstart of anthropics/claude-quickstarts, the HTTP entrypoint `src/server-http.ts` binds the loopback address `127.0.0.1` by default. It refuses to start on another `HOST` until `ALLOWED_HOSTS` is set. That setting, which appears in `.env.example`, holds the public hostname that clients will use. The same entrypoint also uses bearer authentication and performs Host and Origin checks. The README says to set `ALLOWED_AGENT_IDS`, the list of permitted agent IDs, before you deploy as well.